**Q: I'm writing an admin script in PHP and want to list the spend limits we have set. Which SDK release can do that?**

Use version 0.54.0 or later of the Anthropic PHP SDK. That release, dated 2026-09-30, added support for the endpoint that lists spend limits. Version 0.53.0, released the same day, had brought spend limits to the SDK's Admin API coverage, but the list endpoint came one version later.

Subsequent releases extended it. Version 0.58.0 (2026-10-14) added an `organization_type_not_supported` error to spend limit lists, and version 1.0.0 (2026-10-21) added a `workspace_id` filter and the `usage_tier` scope type. Version 1.4.0 (2026-11-02) added generally available methods for spend limits.